**A missing header or a `403` that the application never sent**

An MCP server's application code may send a correct `WWW-Authenticate` header and serve its `/.well-known/` documents, yet Claude's OAuth discovery for the connector still breaks. Running `curl` from a public network against the deployed edge, and not from a tool inside the platform, shows what actually goes out. If the header is absent or renamed, or the `/.well-known/` paths give `403` without the application receiving the request, the cause is the proxy or hosting platform in front of the server.